Mei's translation tool tells Claude Code that a file was already read, logs "marked" when the call returns, and still sees the next edit fail with `File has not been read yet`. A teammate had saved the file in between.

Two rules of `seedReadState(path, mtime)`, a `Query` method in the TypeScript Agent SDK (v0.2.83 or later), explain this. First, `mtime` must be the file's modification time at the moment of the earlier read, in whole milliseconds since the epoch, and Claude Code skips the mark if the file on disk changed after that time. Second, the promise resolves whether or not the file was marked, so resolution says nothing about the outcome.

```typescript
// stat captured when the file was read
const mtime = Math.floor(stat.mtimeMs);
await q.seedReadState("locales/fr.json", mtime);
```

Mei's log line should therefore record only that the call was made.